"I usually hear about a feature the week it ships," says a lone in-house attorney at a consumer app startup. She wonders whether a legal assistant plugin will take any account of how work actually arrives on her desk.

In Anthropic's claude-for-legal repository, the product-legal plugin's setup skill, cold-start-interview, asks about exactly that. Part 2 of the interview covers the review process, and under the heading "How do launches get to you?" it has Claude ask three things. The first is which launch tracker the company uses: Jira, Linear, Asana or a spreadsheet. The second is whether product managers know to loop counsel in, or whether counsel finds out from the launch calendar. The third is how much lead time counsel usually gets and whether it is enough. She can answer that she learns from the calendar and that a week is too little.